"Which parts do we do once, and which parts happen for every meeting?" asks Priya, an engineering lead estimating a feature that tracks her company's Zoom sales demos.

The meeting-details-with-events guide in the partner-built Zoom plugin for Claude (anthropics/knowledge-work-plugins repository) splits the flow into two phases. The setup phase happens one time: the team configures event subscriptions so that Zoom knows which meeting events to send to the app. The runtime phase has two steps. First, the app calls `GET /meetings/{meetingId}` on the Zoom REST API and stores the meeting info: topic, host, settings and `join_url`. Second, it receives meeting events by webhook, meaning Zoom posts a notification to the app when something happens. Priya can therefore plan the subscription work as a one-time task and treat the lookup, storage and event handling as the code that runs for each demo.